**Q: The EFS card is offering to link our internal organization. If I pick the wrong one, I can unlink it afterward, can't I?**

No, the link is permanent. The setup steps on the **Enterprise Frontier Safeguards** card in the Verification Portal (portal.anthropic.com) can either create an internal organization for your company or link one, and that link can't be undone. The internal organization is where your own use of Claude lives. A company offering Enterprise Frontier Safeguards (EFS) to customers on Claude Platform has to keep that use in a different organization from its customers' traffic. Confirm which organization is the right one, and read what can block EFS for an internal organization, before you accept the terms.